Any agent's author in self-hosted Claude Managed Agents can request a signed identity token for a given receiver's audience, so a correctly signed token does not show that the agent deserves access. The MCP server or gateway therefore needs an explicit access rule per agent, and subagents require rules for their own IDs as well. Those rules match on the `agent_id` claim, which is the ID the agent has in the API.